**Q: My MCP client talks to both new and older servers, and some results come back with no `resultType`. Should I reject those?**

A: No, not when they come from a server on an earlier protocol version. In Model Context Protocol (MCP) version 2026-07-28, `resultType` is a string field on results, including the `SubscriptionsListenResult` that closes a `subscriptions/listen` stream, and it indicates the result's type so that the client knows how to parse the object.

The rule has two sides. Servers implementing 2026-07-28 MUST include the field. For backward compatibility, a client that receives a result from a server implementing an earlier version, which does not include `resultType`, MUST treat the absent field as `"complete"`. Your parser should handle such a result as though it carried `"resultType": "complete"`.